`alg`, read from the header of a rejected ID token, shows whether an algorithm mismatch is behind the rejection in Sign in with Claude (beta). The value names the algorithm that signed the token, and the developer compares it with the algorithm the library or service expects. A difference between the two is a mismatch. One example is a header showing ES256, Anthropic's default for these tokens, arriving at a library that expects RS256.